A warehouse-operations copilot on the Claude API needs a new ability to read shift-note files, including in chats that are already open. The developer's first idea is to add one more entry to the tool list.

Adding a regular tool to `tools` mid-conversation is an edit to the history that Claude's earlier `thinking` blocks are checked against. The append-only route has two steps: append the file-reading tool to `tools` with `defer_loading: true`, then announce it with a `tool_addition` block. It requires this beta:

```
anthropic-beta: mid-conversation-tool-changes-2026-07-01
```

That route needs a non-deferred tool already in `tools`. A chat without one takes the other path in a single request: move the file's text out of the opening message or `system`, delete all earlier `thinking` and `redacted_thinking` blocks, and add the file reader as a regular tool. Make that deletion once, between tool rounds, and record it.